The night before a conference talk, a doctoral student needs one figure made in the standalone Claude Science app, and he can no longer sign in. Files that the app saved to projects, like figures and reports, are ordinary files on the computer or server where it was used. He searches the **orgs** folder for one word from the file's name.

On Mac or Linux, this terminal command lists each match's path:

```bash
find ~/.claude-science/orgs -iname "*figure*"
```

On a Mac, a path can be pasted into **Go > Go to Folder** in Finder. On Windows, he would paste `%USERPROFILE%\.claude-science\orgs` in File Explorer's address bar and search for `*figure*`. If he chose another data location, he searches its **orgs** folder too.

He copies the file and leaves the original untouched. This method doesn't include chats.